`.claude/skills/<skill-name>/` is the path pattern at which Claude Managed Agents discovers skills in a mounted GitHub repository. It starts at the repository root and goes one directory level deep, with a directory for each skill. Several nearby layouts are not discoverable: a bare `.claude/skills/SKILL.md` lacking a skill directory, a deeper path such as `.claude/skills/tools/code-review/SKILL.md`, and a `skills/` directory that sits outside `.claude`.